"How Anthropic secures its AI-native software development lifecycle" is an article by Jason Clinton, Anthropic's Deputy CISO, dated July 21, 2026. It describes how Anthropic's Security Engineering team secures the company's software development lifecycle (SDLC), covering the security processes implemented at specific stages and the principles behind them. Clinton intends it to be combined with Anthropic's Zero Trust for Agents framework, and he says everything in the article uses security design ideas from that framework in the implementation.